The CiteLLM connector for Claude provides 15 tools, and every tool name begins with the prefix `citellm_`. Seven of them handle and read PDFs:

```
citellm_open_pdf_upload
citellm_prepare_pdf_upload
citellm_read_pdf
citellm_read_pdf_pages
citellm_search_pdf
citellm_refresh_pdf_access
citellm_delete_pdf
```

CiteLLM is listed in the Claude marketplace on claude.com, where it describes itself as a verification layer for answers drawn from PDFs.